**Q: New admin here. Where's the button that makes Claude Enterprise pull the latest from our directory right now?**

What you want is a manual SCIM sync, and Claude Enterprise offers it in two places in the admin settings:

1. Go to Organization settings > Groups and click "Check for updates" under SCIM sync.
2. Go to Organization settings > Organization and access, scroll to the User provisioning section, and click "Sync."

Either way, you choose whether to sync members, groups, or both. A member sync updates seats, seat tiers and seat roles and can affect login access to Claude. A group sync updates which SCIM groups exist and who belongs to them. A preview appears before anything applies.